**Checklist of read limits on AWS and Google Cloud**

*Experienced with the Compliance API, scoping a Safety Case reader. What constraints apply on the cloud platforms?*

On Claude Platform on AWS and on Claude Models on Google Cloud (Anthropic managed), every message read through the beta Safety Cases API is subject to three limits:

1. One of your organization's Safety Cases must list the message.
2. The message can't have been sent with a user profile. For those, use the Transcript file in the workspace's Case bucket, if there is one.
3. Your organization can send 40 message reads per minute, and reads beyond that return a 429 error.

Also omit the `anthropic-user-profile-id` header on every read, since sending it makes the read fail.